**Q: New here. None of my Claude API tools set `allowed_callers`. Who is able to call them right now, and can I open one up to both Claude and sandboxed code?**

With `allowed_callers` omitted, the default is `"direct"`: the model calls the tool directly in a `tool_use` block.

The array accepts any combination of `"direct"` and `"code_execution_20260120"`. The second value lets code running inside a `code_execution_20260120` or later sandbox call the tool. To permit both, list both:

```json
"allowed_callers": ["direct", "code_execution_20260120"]
```

Some tools are limited. `mcp_toolset` and the wait tool don't take this property, the computer use and browser use toolsets accept only `["direct"]`, and a user-defined tool with `strict: true` can't list a code execution caller.